**Do I have to download everything from `user_usage_report` and filter it myself, or can the API narrow it down?**

The API can narrow it. The legacy Claude Enterprise endpoint `GET /v1/organizations/analytics/user_usage_report` has array filters that accept at most 100 items each, including these:

- `user_ids[]` takes tagged user IDs.
- `models[]` and `products[]` default to all models and all products.
- `slack_channel_ids[]` selects usage originating from specific Slack channels.
- `speeds[]` takes the inference mode `fast` or `standard`.
- `context_windows[]` takes the pricing tiers `0-200k` or `200k-1M`.
- `inference_geos[]` takes `global`, `us` or `not_available`, which matches rows where the inference region is unset.

```
GET /v1/organizations/analytics/user_usage_report?starting_at=2026-03-01T00:00:00Z&speeds[]=fast&inference_geos[]=us
```